Agent tasks for a geological survey firm run on a rack in its own office, next to terabytes of seismic files. The engineer setting up the process that picks up those tasks is about to reuse the company-wide developer role and extend it with whatever turns out to be missing.

A separate role fits better. On Claude Platform on AWS, a self-hosted sandbox worker handles environment work items through the IAM action `aws-external-anthropic:ProcessEnvironmentWork`, which lets it poll for, acknowledge, heartbeat, stop and post results on them. The managed policy `AnthropicSelfHostedEnvironmentAccess` includes this action, so attaching it to the worker's principal supplies the permission. `ProcessEnvironmentWork` should be granted only to principals that run self-hosted environment workers, which rules out adding it to the shared developer role.